**Q: Does Claude generate the video inside Runway, or is it doing some other job?**

Claude's job there is reasoning, and the footage comes from media models. Runway Agent and Runway Ads, two of Runway's core products, are built on a system that chooses the right model and prompt for every shot, drawing on the expertise of Runway's creative experts, with Claude as the reasoning layer. In Runway Agent, that pairing directs 60+ media models from a single conversation. Anthropic's case study on Runway says the result takes customers from a brief to a finished creative asset in hours instead of days.